If someone can't link a freshly created OAuth app for Linked billing (beta) on Claude Platform, check the app's state. New apps aren't live at creation; they start out in testing, which limits linking to a set of named people. Until the app is published and live, a person has to appear on the app's **Test users** list in order to link it.